A freight company is adding Claude account login to its shipment-tracking portal. The project plan reserves time for an approval wait at launch and again for a logo refresh. The company pays for Claude through invoices that Anthropic sends.

That payment arrangement, called invoiced billing, changes the schedule. If Anthropic invoices your organization, a Sign in with Claude OAuth app is live as soon as you publish it from the Claude Console, and later changes to it need no review. Ordinarily, a published app shows **In review** unless Anthropic approves it at once, and a new name, logo, or homepage sends a live app back to review.

The freight team can drop both waits, but it should finish testing sign-in with its test users first, because publishing takes effect immediately. Signing in with Claude is a Beta Service, so behavior can change.